An insurance-quote comparison prototype works against the Claude API, filling in forms on insurers' websites. The company's other Claude workloads run on Amazon Bedrock, and the developer has been asked to move the prototype there too.

The browser and computer toolsets in the Anthropic Python and TypeScript SDKs are in beta on these platforms:

- Claude API
- Amazon Bedrock
- Claude Platform on AWS
- Claude Models on Google Cloud (Anthropic managed)
- Claude Models on Google Cloud (Google managed)
- Microsoft Foundry

Amazon Bedrock is on that list, so the move is possible. The client is the part to swap. The default client, `Anthropic()` in Python or `new Anthropic()` in TypeScript, calls the Claude API. For Bedrock or another listed platform, the developer creates that platform's SDK client in its place, as shown on that platform's documentation page.